**Q: Direct prompt injection: what techniques, and how effective?**

Direct prompt injection means an attacker crafts inputs that override an AI agent's system instructions. Anthropic's "Zero Trust for AI Agents" guide lists three techniques. The first is an explicit instruction override. The second is encoding the payload in a scheme like Base64 or hexadecimal so that it bypasses filters. The third is an adversarial suffix, text that appears meaningless to a human reader but influences the model's output.

On effectiveness, the guide cites research showing that algorithmic approaches can achieve 100% attack success rates, using prompts that transfer across multiple model families.